Whatever audience value is registered with Anthropic should also be what a Google Cloud workload requests for its identity token. If a Workload Identity Federation (WIF) rule for the Claude API has `"audience": "https://api.anthropic.com"` in its `match` object, the workload asks the metadata server for a token with `audience=https://api.anthropic.com`. To confirm what was requested, decode the token and read the claim that holds it, which is `aud`.